`--aligner` and `--genome` are two common parameters of nf-core/rnaseq, listed in the version 3.22.2 reference of the nextflow-development skill in Anthropic's Bio-Research plugin. The first defaults to `star_salmon` and also accepts `star_rsem` or `hisat2`. The second has no default and takes values such as `GRCh38`, `GRCh37`, `mm10` or `BDGP6`. A run that overrides the default aligner looks like this:

```bash
nextflow run nf-core/rnaseq -r 3.22.2 -profile docker \
    --input samplesheet.csv --outdir results --genome GRCh38 --aligner hisat2
```